Does the end customer use your product, or is it a company buying API access from you, such as through a gateway you run? The answer decides one field when you create its Claude API user profile, the record that attributes its traffic. A product user gets `application`, which is set if you send nothing. A buyer of API access needs `passthrough`, and since that isn't the default, your request must include it. The field is `access_type`, shown here in the Python SDK:

```python
client = anthropic.Anthropic()

profile = client.user_profiles.create(access_type="passthrough")
```